Diego's warehouse agent assembles its list of callable functions from plugins written by several teams. Before each run he checks how big the request will be, and after a new plugin shipped, that check began failing with status 400. He wants to know whether the function list is involved.

He is calling the Claude API's `count_tokens` endpoint (`POST /v1/messages/count_tokens`), which accepts `tools`, the definitions of tools that the model may use, and includes them in its total. When the call fails, the value to read is `error.details.error_code` in the response body. Three codes there relate to tools: `available_tools_limit_exceeded`, `tool_name_conflict` and `tool_reference_unresolved`. All three carry HTTP status 400, so the status will not separate them. Diego can group these codes in his error handler and route them to whoever owns the plugins.